**What are these `ping` events in my Claude stream?**

*I'm logging raw output from a streaming Messages API call and see pings between the text chunks. Is something wrong?*

Nothing is wrong. When you set `"stream": true` on a Claude Messages API request, the response arrives as server-sent events (SSE), and that stream can contain any number of `ping` events. They can be scattered throughout the response. One might land, for example, between a `content_block_start` and the first `content_block_delta`. A ping looks like this:

```sse
event: ping
data: {"type": "ping"}
```

Its data holds only the event type. Since neither the count nor the position is fixed, write your parser so that it accepts a ping wherever one appears, and accepts a stream that has none.